A scheduled task in Claude Cowork is created by asking Claude to set one up or by opening Scheduled in the sidebar. This example drafts an update to a /manager-review skill and a kickoff note for managers:

```
Set up a scheduled task for every Monday at 9am: if new cycle files are in People/perf-cycle, refresh /manager-review from those files and draft the kickoff note with instructions for managers.
```

For Claude to use a folder on your computer during the task, the computer must stay on and awake with the Claude desktop app open.